**Why the file is unchanged after Claude proposes a fix**

Suppose `claude-opus-5-6` replies that it found a missing colon in `primes.py`, yet the file on disk is identical to before. That is expected with the Claude API text editor tool, because writing to the file is your application's job. What came back from the Messages API is an instruction: `stop_reason` is `"tool_use"`, and the content holds a `tool_use` block named `str_replace_based_edit_tool` whose input describes the edit:

```json
{
  "command": "str_replace",
  "path": "primes.py",
  "old_str": "    for num in range(2, limit + 1)",
  "new_str": "    for num in range(2, limit + 1):"
}
```

Your code swaps `old_str` for `new_str` in the file at `path`.